**Spotted in our request logs:** two calls to `/v1/files` from our Claude Managed Agents backend, and they did completely different things. Is one of them a bug?

Probably not, so check the HTTP method on each. In the Files API, the collection path `/v1/files` serves two operations. A `POST` uploads a file, and a `GET` lists files. The list request may also carry a `scope_id` query parameter, as in `/v1/files?scope_id=...`, which narrows the results to the files that one session wrote to `/mnt/session/outputs/`. With no filter, the `GET` returns all files uploaded to your account.

The matching TypeScript SDK calls, both in the beta namespace:

```ts
// POST /v1/files
await client.beta.files.upload({ file });

// GET /v1/files?scope_id=...
await client.beta.files.list({ scope_id, betas: ["managed-agents-2026-04-01"] });
```